**Q: Setup's done and I have no idea where to start. Does the employment-legal plugin suggest anything?**

It does. After writing your practice profile, the cold-start-interview skill in Anthropic's claude-for-legal repository asks, "Want to see what I can help with?" If you say yes, it shows a specific, tailored list of what the plugin does best. Its suggested first run is `/termination-review` on a hypothetical termination, which it calls "the skill most likely to surface how the risk calibration reads."

The offer is meant to solve two problems at once: users don't know what to do first, and they don't know what the plugin can do. The skill skips this step if you already named a concrete first task during the interview.